**Annotated terminal session: preparing `tunnel-client` for full inspection**

An engineer's Claude Enterprise MCP tunnel uses the company's own certificates and no setup token. The company trusts its TLS-intercepting forward proxy with the tunnel's tokens and has chosen to inspect all connections. That choice is the only one under which `tunnel-client` needs the proxy's certificate authority (CA), with or without a setup token. Had the tunnel client been exempted, the engineer would not rebuild it, because the trust lets the proxy read tokens.

She begins with cosign 3 or later, checking all three published artifacts by digest:

```bash
(
  set -- \
    --certificate-identity-regexp '^https://github\.com/anthropics/(mcp-gateway|tunnel)/\.github/workflows/publish\.yml@refs/heads/main$' \
    --certificate-oidc-issuer https://token.actions.githubusercontent.com
  for REF in \
    us-docker.pkg.dev/anthropic-public-registry/charts/tunnel@<chart-digest> \
    us-docker.pkg.dev/anthropic-public-registry/images/tunnel-gateway@<gateway-digest> \
    us-docker.pkg.dev/anthropic-public-registry/images/tunnel-client@<client-digest>
  do
    cosign verify "$@" "$REF" > /dev/null &&
      cosign verify-attestation --type slsaprovenance1 "$@" "$REF" > /dev/null &&
      echo "Verified $REF" || exit 1
  done
)
```

The two `--certificate-` options are shared by both cosign commands through `"$@"`. Three `Verified` lines print, so she can deploy by these digests. With fewer she would have stopped.

Next to `forward-proxy-ca.crt` she writes four lines that put the certificate in `/etc/ssl/certs/` with mode 644:

```dockerfile
# check=skip=InvalidDefaultArgInFrom
ARG IMAGE
FROM ${IMAGE}
COPY --chmod=644 forward-proxy-ca.crt /etc/ssl/certs/forward-proxy-ca.crt
```

The `IMAGE` argument receives the published client image at the digest that just passed:

```bash
docker build --platform linux/amd64 --build-arg IMAGE=us-docker.pkg.dev/anthropic-public-registry/images/tunnel-client@<client-digest> \
  -t registry.example.corp/tunnel-client:<chart-version>-1 . &&
  docker push registry.example.corp/tunnel-client:<chart-version>-1
```

Her image is unsigned by Anthropic, and her team now has to keep it current.